Two mechanisms can surface what a user and Claude exchanged during a Cowork or Claude Code session. One is OpenTelemetry logging, which can include prompts and responses among the telemetry it sends to your own collector. The other fetches a retained per-session transcript from Anthropic on request, authenticated with an existing Compliance Access Key. Anthropic recommends the second for retrieving session content, and it is the Compliance API, whose session endpoints cover Claude Enterprise organizations.